"Why not just interrupt the session?" asks a security reviewer reading an incident runbook for agents that run in NVIDIA OpenShell sandboxes. In the openshell-policy reference in anthropics/claude-quickstarts, an interrupt alone is not a stop, so the network and the sandbox go first. After recording the stop in its ledger, `agentpolicy stop` takes three steps in order for each running sandbox the stop covers:

1. It replaces the sandbox's network rules with none through `UpdateConfig`, which hot-reloads, so no new connection leaves the sandbox whatever the agent loop does. In testing, the OpenShell supervisor picked up the empty policy about eight seconds later.
2. It calls `StopSandbox`, which ends the worker and its tools. A sandbox in Error is deleted instead.
3. It sends the Claude Managed Agents session `user.interrupt`, using the operator's API credential.